**Q: So if I refresh the page while the Allow/Deny buttons are showing in the assistant-ui Managed Agents demo, they come back? It seemed to work, but I don't see why.**

They do come back, because the approval gate is a stopped session rather than UI state. When a tool such as bash needs approval, a Claude Managed Agents session emits `session.status_idle` with this stop reason and waits:

```
stop_reason: { type: "requires_action", event_ids: [...] }
```

In the assistant-ui quickstart from anthropics/claude-quickstarts, the reducer, which maps session events to chat messages, reads that event and stamps `approval: { id }` onto the tool part. The buttons render from that stamp, not from a flag that a component set. The pending request is in the session's event log, so the gate survives a reload.